Every Friday, Hannah notes down how her engineering organization's central Claude Code setup is configured, so that she can spot changes. She would rather have a Rust job fetch it, and occasionally change it.

The Anthropic Rust SDK offers the configuration of Claude Code managed settings as a beta organization resource:

```rust
client.beta().organization().claude_code().managed_settings().configuration()
```

Two methods share the path `/v1/organizations/claude_code/managed_settings/configuration`, which contains no ID. `retrieve(ConfigurationRetrieveParams)` sends `GET`, and this is the call for Hannah's weekly snapshot. `update(ConfigurationUpdateParams)` sends `POST` when she needs to change the configuration.

Both calls, once awaited, return `BetaClaudeCodeManagedSettingsConfiguration`. Her job can therefore record the result of an update with the same code that records the Friday snapshot.